A developer of a Claude-based math homework helper divides her eval questions into training, validation and held-out test groups. She grades several qualities, and colleagues looking at her homemade spreadsheet chart keep asking which quality the bars measure.

The hillclimb `state.json` (schema v2), which the renderer turns into `report.html`, models this in its optional `summary` object:

```ts
summary?: {
  headline_metric?: string,
  test?:  SplitScore,
  val?:   SplitScore,
  train?: SplitScore,
}
```

`test`, `val` and `train` are optional `SplitScore` values, one score per split. `test` is the headline and is shown with confidence interval (CI) bars. `headline_metric` is the id of the metric over which those scores were computed, and it titles the score-by-split chart. If her scores come from a metric with id `correct`, setting `headline_metric` to `"correct"` tells readers what the chart measures.